# Worked Example: A Sprint Run in TestDino, From Creation to Result

Consider three requests that the testdino-manual-runs skill, part of the TestDino plugin in anthropics/claude-plugins-community, lists as a good fit:

```text
create a manual run for sprint MS-12
assign TC-156 in RUN-12 to alice@example.com
mark TC-156 as passed in RUN-12
```

The skill's preferred flow gives the frame for handling them. It runs from `health` (needed when `projectId` is unknown) to `list_manual_runs`, then `get_manual_run`, then `create_manual_run` or `update_manual_run`, then `list_run_test_cases`, and finally `update_run_test_case`.

**The first request** concerns the run itself. Metadata at the run level is the job of `create_manual_run` or `update_manual_run`, and a new run calls for the former. Should the payload include `tags` or `linkedIssues`, each has to be a JSON array, a rule that holds for update payloads too.

**The second request** moves to a single case, so the last two steps of the flow apply: `list_run_test_cases` comes first and `update_run_test_case` follows. The user gave an email address rather than a user ID, and that is enough, since `updates.assigneeUserId` accepts either one. The value `alice@example.com` can be passed as it stands.

**The third request** also ends in `update_run_test_case`, this time setting `updates.result`. The field tolerates a display form, but the skill calls the canonical form safest, so `passed` is the value to send. Other canonical values that the skill names are `failed`, `blocked`, `skipped`, `retest` and `untested`.